# Worked Example: The Timestamps in a Short-Lived Zoom Meeting SDK Token

A Zoom Meeting SDK signature is a JWT (JSON Web Token) that authenticates a user joining a meeting. For security, the Meeting SDK authorization reference in the Zoom plugin of Anthropic's `knowledge-work-plugins` repository recommends tokens with a short expiry, and it computes the times like this:

```javascript
const iat = Math.floor(Date.now() / 1000) - 7200; // 2 hours in the past
const exp = Math.floor(Date.now() / 1000) + 10;   // 10 seconds from now

const payload = {
  sdkKey: SDK_KEY,
  mn: meetingNumber,
  role: role,
  iat: iat,
  exp: exp,
  tokenExp: exp
};
```

Let T stand for `Math.floor(Date.now() / 1000)` at the moment of generation.

1. The issued-at claim `iat` is T − 7200, which is 2 hours before generation.
2. The expiration claim `exp` is T + 10, which is 10 seconds after generation.
3. The token expiration claim `tokenExp` receives the same value as `exp`.
4. Subtracting gives `exp - iat` = 7210 seconds, or 2 hours and 10 seconds.

That last figure explains the backdating. The reference states that Zoom requires `exp - iat >= 2 hours`. If `iat` were T itself, an `exp` of T + 10 would leave a gap of only 10 seconds and miss the requirement. Moving `iat` 2 hours into the past satisfies the rule while the token still expires 10 seconds after it is made.

Ten seconds may look tight, but the reference considers the window sufficient because the token is generated just before the user joins.